The owner of a twelve-person architecture studio on the Claude Team plan has been emailing her project-brief instructions to each new hire and asking them to set Claude up by hand. Provisioning a skill replaces that routine. A skill gives Claude specialized knowledge or a workflow, and owners of Team and Enterprise organizations can provision skills for all users.

A provisioned skill appears in each member's Skills list with a team indicator. Members can toggle it on or off according to their preferences, so a designer who never writes briefs can switch it off.

Members aren't limited to what the owner provides. Once skills are enabled at the organization level, they can also toggle on example skills and upload their own personal skills.